The standard Compliance API JSON error envelope wraps errors on every Access Transparency transparency log endpoint (beta), including those that normally return text or binary data. `401` means the key is invalid, deactivated or expired. `403` means the key lacks the required scope. `503` signals that the log is temporarily unavailable, so retry with backoff. `429` means rate limited: these endpoints share the Compliance API's limit for each parent organization, and clients should honor `retry-after`.